**Q: Wouldn't it be tidier to drop our corporate root and its key into the Claude Enterprise MCP tunnel deployment than to mint yet another CA?**

Don't do that. Keep your company certificate authority (CA) out of the deployment. A CA key placed there is readable by anyone who can read `data/` on Docker Compose, or the namespace's Secrets on Kubernetes, and for a corporate root that would expose your company's signing key.

With the "Your own CA" option, create a CA for this tunnel only, since its key lives in the deployment. If no CA key may be in the deployment at all, choose "Your own server certificate". That option still calls for a CA dedicated to the tunnel, and you issue and renew the certificate yourself.